# Claude Platform: Questions and Answers for Purchasing Teams

**Can an existing Anthropic commitment pay for partner products?**
Yes, through Claude Marketplace. It allows customers to apply the commitment they already have with Anthropic toward Claude-powered solutions offered by Anthropic's partners.

**Is there a lower price for high-volume work?**
Batch processing is built for large volumes of requests. The requests are processed asynchronously and cost less, and Anthropic's Claude Platform page promotes the option with the line "Save 50% with batch processing."

**Will Anthropic train Claude on a commercial customer's data?**
Under the heading "Your data stays yours," the Claude Platform page says: "By default, Anthropic does not use customer data from commercial deployments to train Claude."

**What does ZDR stand for, and which offering includes it?**
ZDR is zero data retention. Enterprise Frontier Safeguards gives customers the privacy of ZDR together with safeguards for detecting misuse. Anthropic describes those safeguards as state-of-the-art.

**Does every customer receive Enterprise Frontier Safeguards?**
Anthropic states that the offering is for eligible customers, so eligibility is a condition of access.

**Are the training default and Enterprise Frontier Safeguards the same thing?**
They are listed as separate items. The first concerns whether data from commercial deployments is used to train Claude, and it is stated as Anthropic's default. The second concerns data retention and misuse detection, and it is limited to customers who are eligible.